**YUV420 buffer indexing for Zoom Video SDK frames**

YUV420 frames from the Zoom Video SDK are read from three buffers, and the Zoom plugin's WinForms guide indexes them differently when converting to RGB. For the pixel at column `x` and row `y`, the Y value comes from the full-resolution position. U and V come from half-resolution positions, with both coordinates divided by two. Each buffer has its own stride.

```cpp
int Y = yBuffer[y * yStride + x];
int U = uBuffer[(y/2) * uStride + (x/2)];
int V = vBuffer[(y/2) * vStride + (x/2)];
```